Asset-comps, a skill in Anthropic's anthropics/life-sciences repository, addresses three kinds of competitor that a US-centered search can miss. Private companies and academic sponsors often have no public filings, so the skill directs Claude to conference abstracts, sponsor pipeline pages and recent review articles. Licensed or partnered molecules can carry a different code name and sponsor in each region, and these are recorded as `aliases` so each molecule is counted once. The skill also looks for generics and biosimilars of the standard of care that could arrive before the likely launch of the subject asset, the drug being analyzed.